**Q: My pipeline draft runs `ant apply --yes .` on every pull request. Review, please?**

Change three things. First, replace `.` with the resource directories your project has, because walking `.` also applies look-alike files elsewhere in the repo. Second, pull requests should only preview. Use `--yes` solely on push to the default branch, where the merge is the approval. Third, commit `claude-lock.json`, the file recording resource IDs, after the apply.

```sh
ant apply --dry-run agents environments   # pull requests
ant apply --yes agents environments       # push to the default branch
```

Run both from the directory that holds `claude-lock.json`, normally the repo root. The Anthropic CLI's `ant apply`, which syncs Claude Managed Agents resources from files, needs `ant` 2.18.0 or later on the CI runner.